**Q: 88% on review sentiment labeling via the Claude API. Good?**

That number can't be judged alone. First check class balance, which is how the labels in your eval set are distributed. Then compute the majority-class baseline: the score earned by always answering with the most common label. If 85 of every 100 reviews in the set are positive, always saying "positive" scores 85%, and your 88% is only three points above it. If the labels are split evenly between two classes, the baseline is 50% and 88% means much more. For any classification-style eval, report the majority-class baseline right next to the model's score so that readers can make this comparison.